# Plan review: rebranding a connector in the Claude directory

A team is renaming its product from Acme Notes to Acme Pages. Its remote MCP server is already published in the Claude connector directory, and a developer drafted this plan for the dashboard at claude.ai/directory/manage.

> 1. Change the display name to "Acme Pages". Cosmetic, so no review needed.
> 2. Update the URL slug to match the new name.
> 3. Submit. The changes are final from that moment.
> 4. Enter the new OAuth client ID and secret among the listing metadata fields.

**Comment on step 1.** The edit is possible from the submission detail page, but it isn't merely cosmetic. Renaming a server that is already published affects existing users, and it has to go through re-review. Add that review to the schedule.

**Comment on step 2.** Remove this step. The slug determines the listing URL, so it has been permanent since publication, and the field is locked. The listing will carry the new display name at its original address.

**Comment on step 3.** Submission starts a review and doesn't finalize anything. You save edits while working and then submit them, after which they appear as pending until a reviewer approves them. During that period the team can still discard them, which helps if the launch plan shifts.

**Comment on step 4.** Sign-in settings have their own area. On the submission detail page, find **Connection & authentication** and click **Edit authentication** or **Author authentication**, depending on which button appears. That is the route for changing how users sign in, and it includes the OAuth client ID and secret that Anthropic holds for the connector.

**Revised plan:** edit the display name, save, submit, and wait for approval; keep the slug; update the OAuth client through **Connection & authentication**.